A live dashboard is one of the two kinds of command-center page in the Claude for Manufacturing plugin, and it is used for Operations and Quality. The first run publishes it to the user's Claude artifact store, and every later run updates it in place at the same URL, following `live-dashboard.md`. This does not break the plugin's rule that Microsoft 365 is read-only by default, because the artifact store is the user's own Claude account. It is neither M365 nor a system of record.